**SCIM from Entra is running, but people can't log in to Claude through SSO. What should I check first?**

Compare the two email attributes. With Microsoft Entra ID, the attribute used for the SCIM email and the one used for the SSO email claim must be identical, typically user.mail, and mismatches are the most common cause of Claude login failures. Look at **Attributes & Claims** under the Claude application's SAML settings, then at **Mappings** under Provisioning, and make sure both point to the same field. This applies wherever SCIM is used, meaning Enterprise plans and eligible Console organizations. The Help Center article "Microsoft Entra ID SSO/SCIM email mismatch" covers troubleshooting.